**Q: Which team at Anthropic handles it if I want prompts and outputs on `api.anthropic.com` not to be stored? Support, sales, someone else?**

Sales. The arrangement is called zero data retention (ZDR), and on the first-party Claude API you request it by contacting the Anthropic sales team at claude.com/contact-sales.

ZDR prevents prompts and responses from being stored at rest after the API response is returned, except where needed to comply with law or combat misuse. It is enabled per organization and covers only ZDR-eligible features. The Batch API, the Files API and code execution are stateful and fall outside Legacy ZDR. The route can differ on other platforms: for Claude Platform on AWS, contact your Anthropic account representative.